Breaking down or narrowing a report by organization in Claude's beta Usage and Cost Analytics API is reserved for a parent organization's key. Any other credential receives an error when it groups by `organization_id` or sends the `organization_ids[]` filter, which the Go SDK calls `OrganizationIDs` and the Java SDK calls `organizationIds`. A similar failure depends on teams: an organization that doesn't have them available gets an error from the `rbac_group_id` dimension.